An admin panel for a podcast show-notes service lets staff edit the spending limit on running agent sessions. Three edits fail with a 400: one lowers the limit, one puts a limit on an older unlimited session, and one restores a limit that a colleague deleted.

Each matches a rule for session budgets in Claude Managed Agents (beta). First, a new cap must be strictly greater than the session's consumed list cost, its spend at public list rates. A value at or below it returns `budget.max_list_cost must be greater than the session's consumed list cost`. The panel should read `usage.list_cost` and go a cent or more above it.

Second, a budget attaches only at creation, so a session created without one cannot gain one. Third, removal is permanent for that session. Staff who want to keep a cap should change the budget instead of removing it.